A technical writer, Nomvula, has an agent that fixes headings across dozens of Markdown files, and she wants it to make its edits without stopping to ask about each one. In the Claude Agent SDK, the permission mode `acceptEdits` does this: it auto-accepts the agent's file edits without prompting. The option is spelled `permission_mode` in Python and `permissionMode` in TypeScript.

```python
options = ClaudeAgentOptions(
    enable_file_checkpointing=True,
    permission_mode="acceptEdits",
    extra_args={"replay-user-messages": None},
)
```

```typescript
const opts = {
  enableFileCheckpointing: true,
  permissionMode: "acceptEdits" as const,
  extraArgs: { "replay-user-messages": null }
};
```

Since she won't approve each change as it happens, she pairs the mode with file checkpointing, the SDK feature that backs up files before the Write, Edit, or NotebookEdit tools modify them. If she dislikes the result, she can rewind those files to their earlier content.